**Worked example: locating usage that is reported elsewhere**

An analyst is reviewing her organization's data from the Claude API's beta organization Analytics API. Four questions come up, and each is answered by the API's attribution rules and types.

*Case 1: older Claude Meetings work is absent from `claude_meetings`.* In `BetaAnalyticsProductFilter`, the type that lists product surfaces, `claude_meetings` means work that Claude Meetings runs on behalf of the organization and not for a user account. Part of that work is reported under `claude_code`, and this includes work done before the organization's reports started showing `claude_meetings`. She looks under `claude_code` as well.

*Case 2: Claude used a colleague's connectors during a meeting.* That usage never appears under `claude_meetings`. Claude Meetings usage other than work run for the organization counts as the member's own usage.

*Case 3: a researcher used the Claude Science plugin in chat.* The `science` value denotes Claude Science, yet plugin use in chat and Cowork can land under `chat`, `cowork` or `chat_cowork_unified` instead. She checks those three values too. For one user's Claude Science activity metrics on a given day, the relevant object is `BetaAnalyticsScienceMetrics`.

*Case 4: a skill was used by members who had Chat and Cowork unified turned on.* Chat and Cowork unified is Cowork's features inside claude.ai chat. A skill's use there on one day is held in `BetaAnalyticsSkillChatCoworkUnifiedMetrics`, divided into `chat` for chat conversations and `sessions` for Cowork sessions. The objects `BetaAnalyticsSkillChatCoworkUnifiedChatMetrics` and `BetaAnalyticsSkillChatCoworkUnifiedSessionsMetrics` cover those two kinds of use, recorded while members had the feature turned on.